An open-source maintainer inherited a Claude Code plugin whose slash commands sat as Markdown files in a `commands/` folder. Newer plugins she looked at had no such folder, and she wondered whether her files loaded differently and what to use for her next plugin.

The README of the example-plugin in Anthropic's claude-plugins-official repository answers both points. The `commands/*.md` layout is a legacy format, and it "is loaded identically to `skills/<name>/SKILL.md` — the only difference is file layout." Her inherited commands therefore load the same way as skills do. For new plugins, the README advises preferring the `skills/` directory format, in which each skill is a `SKILL.md` file in its own subdirectory. The example-plugin itself still contains `commands/example-command.md`, kept as a reference for the legacy layout, so she could compare it with `skills/example-command/SKILL.md` in the same plugin.